An admin screen for a drone-mapping team's agent shows friendly switches such as "List issues". Its developer intends to send those labels straight into the agent's per-tool settings for GitHub's server.

The labels have to be mapped first. In Claude Managed Agents (beta, header `managed-agents-2026-04-01`), the `name` in each `configs` entry of an `mcp_toolset` is the bare tool name, as the Model Context Protocol (MCP) server reports it. For this switch that is `list_issues`, with no display wording and no server prefix. The server is already identified by `mcp_server_name`:

```json
{
  "type": "mcp_toolset",
  "mcp_server_name": "github",
  "default_config": { "enabled": false },
  "configs": [{ "name": "list_issues", "enabled": true }]
}
```

The screen can keep its labels for display and store the server-reported name beside each one.